**I run a handful of Claude Code sessions side by side, and a coworker told me each one keeps the entire program bundle in memory the whole time. Is that still how it works?**

That describes the earlier behavior. According to Anthropic's changelog, Claude Code now loads code on demand, where previously the whole bundle stayed in memory. Anthropic puts the saving at roughly 40 to 70 MB of memory per session. Because the figure is given per session, it applies to each of the sessions you have open. It is an approximate range from Anthropic, so it should be read as an estimate and not a fixed amount.